Customers of a smart thermostat maker write in all day, and a support triage agent on Claude Managed Agents reads what they send. One ticket contained hidden instructions. The agent followed them, and risk detection now shows a high-risk session for it.

The fix in this case is to turn off the tools that the agent doesn't need. The administrator clicks **Open agent** to make the change, or sends the prompt under **Fix with Claude Code** to Claude Code with **Open in**.

Existing sessions come next, because they still have their original tools. The administrator interrupts the running ones, then updates each session's tools or archives it, knowing that an archive is irreversible and can lose files. Coordinators and clients that pin the old version get updated as well.